Claude Opus 4.7 launched on April 16, 2026, as a model for complex reasoning and agentic coding. Its pricing is $5 / $25 USD per MTok (million tokens), the same as Claude Opus 4.6. Compared with Opus 4.6, it includes an updated tokenizer and API breaking changes, so review the migration guides before upgrading.